**The settings document inside a Claude apps gateway policy**

The value under a policy's `code` or `cli` key in `gateway.yaml` is a whole Claude Code `managed-settings.json` document expressed as YAML. Its schema is the one an administrator would deploy through MDM or at `/etc/claude-code/managed-settings.json`.

When the document reaches a developer, the Claude Code CLI applies it at the managed tier. That tier ranks above user and project settings, and the delivered document takes the place of server-managed settings. As a consequence, the CLI ignores any settings that only OS-level policy sources may supply, such as `policyHelper` and `wslInheritsWindowsSettings`.

Validation happens before delivery. At boot, the gateway compares each document with the CLI's settings schema, and a top-level key it doesn't recognize fails the boot with an error listing all offending keys. Some parts of the schema are left open on purpose, because newer clients may recognize entries that the gateway's schema doesn't. `env`, `pluginConfigs`, and keys nested under `permissions` are among these, and they accept arbitrary values.

The schema in use is the one bundled with the gateway's installed version. A top-level key introduced by a newer Claude Code release can go into a policy only after the gateway has been upgraded. Smoke-test each new policy on a single client before rolling it out.

Delivery and enforcement are separate matters. The `availableModels` allowlist is enforced by the CLI and also by the gateway at `/v1/messages`, so a patched client can't get around it. With `enforceAvailableModels: true`, the Default model option resolves inside that list:

```yaml
cli:
  availableModels: [claude-opus-4-8, claude-sonnet-4-6, claude-haiku-4-5]
  enforceAvailableModels: true
```

Keys such as `permissions`, `allowManagedPermissionRulesOnly`, `env`, `hooks`, and `managedMcpServers` are enforced by the CLI alone.